An interior-design service keeps a lead agent whose old `coordinator` list mixes three things: a stylist given as a plain ID, a cost estimator pinned to version 2, and an advisor model consulted mid-turn. The developer wants to know where each one lands in the newer format.

In Claude Managed Agents (beta), moving to `multiagent_20261001` splits that list. The agent entries go to `subagents.predefined_agents` in exactly the forms they had. The advisor leaves the list and becomes its own `advisor` member.

```python
multiagent = {
    "type": "multiagent_20261001",
    "subagents": {"type": "enabled", "predefined_agents": [
        stylist.id, {"type": "agent", "id": estimator.id, "version": 2}],
        "inline_agents": {"type": "disabled"}},
    "advisor": {"type": "enabled", "model": advisor_model},
    "workflows": {"type": "enabled",
                  "predefined_agents": [stylist.id, estimator.id],
                  "inline_agents": {"type": "disabled"}},
}
```

All of it travels in one `agents.update()`. Because `workflows` (background runs of many agents) is enabled, that update also includes a `system` prompt line saying when to start a run.